Self-serve product analysis and dashboard creation became available to teams in PayPal's product organization through Claude, the company's case study on claude.com reported. Those teams also came to depend less on engineering and data analysts. The reduced dependence came from a tool for data queries and retrieval that PayPal's product team built itself: a custom MCP server.